Awaiting Claude API calls directly in `main` calls for an async entry point and a runtime to drive it. With the beta Anthropic Rust SDK, the program's outer shape looks like this:

```rust
#[tokio::main]
async fn main() -> anthropic::Result<()> {
    let client = Client::from_env()?;
    Ok(())
}
```

The return type is the SDK's `anthropic::Result<()>`. The runtime behind the attribute is Tokio, brought in by `cargo add tokio --features macros,rt-multi-thread` in addition to the SDK crate itself.